**Glossary: configuration terms for Claude Models on Google Cloud (Anthropic managed)**

This platform is the Anthropic-operated Claude API reached through a Google Cloud project. It is distinct from Vertex AI, which Google operates. Its SDK clients, such as Python's `AnthropicGoogleCloud`, are in beta. The terms below describe what those clients need to know before they send a request.

*Project ID.* The Google Cloud project through which the API is reached. A client takes it from the first place that supplies one: the constructor, then `ANTHROPIC_GOOGLE_CLOUD_PROJECT`, then `GOOGLE_CLOUD_PROJECT`, then Application Default Credentials.

*Application Default Credentials.* The mechanism from which the SDK clients obtain a Google access token. It doubles as the last resort for the project ID, but only for credential types that carry a project.

*Workspace ID.* An identifier starting with `wrkspc_`, read from `ANTHROPIC_GOOGLE_CLOUD_WORKSPACE_ID`. The Claude Console shows it under Settings > Workspaces. Developers who can't open the Console have to get it from a colleague who can.

*Base URL.* Set through `ANTHROPIC_GOOGLE_CLOUD_BASE_URL`. It is the alternative to a workspace ID: a client given neither of the two raises an error.

*Location.* Read from `ANTHROPIC_GOOGLE_CLOUD_LOCATION`. Its default is `global`, and that default should be left alone.

*Endpoint.* The URL that requests go to. The client builds it from the project ID, workspace ID and location, so it should never be typed into SDK code.

*Organization-level route.* Any path that starts with `/v1/organizations/`. These routes don't need a workspace ID.

*User profile route.* The `/v1/user_profiles` routes, the second group that works without a workspace ID.